**Offering several versions of one model family in Claude Code's `/model` picker on Amazon Bedrock**

Exposing two Opus versions in the `/model` picker, each with a separate application inference profile ARN, goes beyond what the `ANTHROPIC_DEFAULT_*_MODEL` environment variables support, since those allow one inference profile per family. For Claude Code on Amazon Bedrock, per-version routing belongs in the settings file, under the setting called `modelOverrides`:

```json
{
  "modelOverrides": {
    "claude-opus-4-7": "arn:aws:bedrock:us-east-2:123456789012:application-inference-profile/opus-47-prod",
    "claude-opus-4-6": "arn:aws:bedrock:us-east-2:123456789012:application-inference-profile/opus-46-prod"
  }
}
```